Skills are reusable instruction sets that teach Claude specialized workflows and domain expertise. A custom Skill can be built in two ways, through natural conversation or through manual configuration. Organizations on Claude Enterprise can provision Skills, which means deploying them across teams and managing an organizational skills catalog.